Running a command automatically whenever a Claude Code session opens calls for a hook on an event that covers both new sessions and resumed ones; that event is `SessionStart`. For the opposite moment, when the session terminates, Claude Code provides a separate event named `SessionEnd`. Hooks here means user-defined shell commands, HTTP endpoints, MCP tool calls, LLM prompts or subagents that Claude Code executes when their event fires.